# Code review: a bulk plugin archive downloader

The script under review fetches many archives from Anthropic's Plugins API for a Claude Enterprise organization, reading plugin and version ID pairs from a file.

```bash
while read PLUGIN_ID VERSION; do
  curl https://api.anthropic.com/v1/organizations/plugins/$PLUGIN_ID/versions/$VERSION/content \
      -H "Authorization: Bearer $ANTHROPIC_API_KEY" \
      -o "${PLUGIN_ID}_${VERSION}.zip" &
done < versions.txt
```

**Missing header.** The call sends neither `anthropic-version` nor `anthropic-beta`. The header `anthropic-beta: ce-plugins-2026-09-01` is optional on this endpoint, but a request that goes without it must carry `anthropic-version`.

**Unbounded concurrency.** The trailing `&` launches every request at once. The limit is 300 requests per minute for the organization in which the key was created, or for the parent organization when the key has no organization of its own. All Plugins API `GET` and validation requests draw on that same allowance, so this script competes with other Plugins API traffic counted against that organization.

**Errors go unread.** A failed response would be saved under a `.zip` name. Apart from the general HTTP errors, this endpoint can report `cmek_key_disabled` or `cmek_key_network_blocked` with HTTP 400, or `sandbox_egress_restricted` with HTTP 403, in `error.details.error_code`.

The revision adds the header, runs sequentially with a pause and prints the code:

```bash
while read PLUGIN_ID VERSION; do
  out="${PLUGIN_ID}_${VERSION}.zip"
  status=$(curl -s -o "$out" -w '%{http_code}' \
      https://api.anthropic.com/v1/organizations/plugins/$PLUGIN_ID/versions/$VERSION/content \
      -H 'anthropic-version: 2026-10-21' \
      -H "Authorization: Bearer $ANTHROPIC_API_KEY")
  case "$status" in
    4*|5*) jq -r '.error.details.error_code' "$out"; rm "$out" ;;
  esac
  sleep 1
done < versions.txt
```